**Consumer Procurement Entitlement Manager role**

Consumer Procurement Entitlement Manager is the Identity and Access Management (IAM) role required of whoever enables a Claude model on Google Cloud (Google managed). Its ID is `roles/consumerprocurement.entitlementManager`. Enabling happens in Model Garden, the part of the Google Cloud console where each model has its own card: open the card for each Claude model you will use and click Enable.